The Code w/ Claude 2026 workshop "Ship your first Managed Agent" named three takeaways in its session description. Attendees would leave with a running agent built on Anthropic's Managed Agents platform, and with the mental model for the server-side loop. The third takeaway was a roadmap to production features, and the description gave subagents, vaults and memory as examples of them.